A product manager wants phone apps added to her company's offering, but the only people with mobile expertise are busy. She asks whether someone in her role has got such work started without them. At Base44, a vibe-coding platform, one did. Anthropic's July 2026 customer story reports that a product manager wanted to bring native mobile app building inside Base44 and pointed Claude Fable 5 at the job. After roughly two and a half hours he had a working environment that was about 90% of what the team needed to move to production. Previously, changing Base44's native mobile infrastructure was something only engineers with mobile expertise could do, and this type of work had to wait for the top three engineers or a specialist to free up.